The head of an advisory practice is deciding who on her staff should try a new Claude connection. One advisor has back-to-back client reviews to prepare for, a back-office colleague is chasing a question about a client's bill, and a third person periodically combs through all the firm's accounts looking for something worth acting on.

All three match the audience named for the Black Diamond plugin for Claude. Its marketplace listing says it is "Built for advisors and operations teams prepping for client meetings, researching billing questions, or scanning the book for opportunities." The plugin supplies client, portfolio, and performance data from Black Diamond. The advisor can pull performance and holdings ahead of a meeting, the operations colleague can review fees and transactions, and the person scanning the book can look for rebalancing and tax loss harvesting opportunities.